**Do I send the tool list to Claude once, or on each request? (Ruby MCP client)**

Send it on each request. The Ruby client in the Model Context Protocol (MCP) "Build an MCP client" tutorial (docs version 2026-07-28) passes `tools` on every Claude API call so that Claude can keep calling tools across turns. All calls go through one private helper built on the Anthropic Ruby SDK:

```ruby
def chat(messages, tools)
  anthropic_client.messages.create(
    model: ANTHROPIC_MODEL,
    max_tokens: MAX_TOKENS,
    messages: messages,
    tools: tools
  )
end
```

Here `ANTHROPIC_MODEL` is `"claude-haiku-5-5"` and `MAX_TOKENS` is 10000. The `process_query` method calls `chat(messages, available_tools)` for the initial query and again after each batch of tool results, so follow-up requests carry the same tool definitions as the first one.